`disable_parallel_tool_use: true` turns off parallel tool use, the behavior where Claude calls multiple tools in one response, in the Messages API. The behavior is on by default there. The setting goes inside the `tool_choice` object and is not a top-level request parameter. In the Python SDK, this argument to `client.messages.create` applies it:

```python
tool_choice={"type": "auto", "disable_parallel_tool_use": True}
```

Managed Agents works differently: parallel tool use is always on.